A roofing contractor loses track of which prospects to phone back, while his sister, who runs a café, is trying to fill two barista jobs. Both are setting up Anthropic's Small Business plugin.

The `smb-onboard` skill's connector priority matrix pairs each headache with two tool categories to link first and a recipe that proves value:

- Customer follow-up: CRM, then mail, with `lead-triage`, the growth quick-win that ranks who to call back first.
- Hiring or job posts: mail, then calendar, with `job-post-builder`.
- Staying organized: Desktop (folder setup), then mail, with a Desktop folder structure demo.
- Scheduling overload: calendar, then mail, with `business-pulse`.

The roofer lands on the first row, so his CRM is linked first. The café owner lands on the second and starts with mail.